Marisol administers access for an internal fleet of MCP servers. She has drafted a proposal on what a token should mean and which applications may call which servers. Because tokens travel over the connection, she plans to send it to the people who work on MCP transports.

That would be the wrong destination. The MCP Transports Working Group places authorization protocol mechanics, credential and token semantics, application identity and authorization policy out of scope. Authorization mechanics remain with the Auth IG, and broader security requirements remain with the Security IG.

The Transports group's part is narrower: it coordinates with those groups on how transport bindings carry authorization data that has been agreed. Marisol's draft concerns token meaning and policy, so Transports cannot take it on. Only a follow-up question about carrying the agreed data in a binding would involve that group.